**Q: Where would I see a record of Anthropic using my Azure key? Anything to configure up front?**

Yes, one thing: a diagnostic setting on the vault for the `AuditEvent` log category. When Claude Platform or Claude Enterprise uses a customer-managed encryption key (CMEK) stored in Azure Key Vault, Anthropic performs operations on that key. Those operations leave an audit trail only if the vault has this diagnostic setting. A vault without it keeps no trail of them.

Treat it as a prerequisite. Add the `AuditEvent` diagnostic setting before you begin setup, ahead of creating the key and granting Anthropic access to it.